**PowerShell installer and winget as ways around curl's revocation check**

The Claude Code PowerShell installer downloads through .NET and doesn't fail when the certificate revocation server is unreachable, so it avoids curl's revocation check on Windows entirely. Run it from PowerShell:

```powershell
irm https://claude.ai/install.ps1 | iex
```

`winget install Anthropic.ClaudeCode` is a second option, and it avoids curl entirely. Either one helps when curl fails because the network blocks revocation lookups.